**Does `total` in Claude's `task_budget` cover output tokens only? And what happens if I leave out `remaining`?**

It covers more than output. In the Claude API's beta task budgets feature (header `task-budgets-2026-03-13`, on models such as `claude-opus-5-6`), `total` is the number of tokens Claude can spend across the agentic loop, counting thinking, tool calls, tool results and output.

Omitting `remaining` is fine. That optional field carries a budget remainder over from a prior request, and it defaults to `total` when absent. The third field, `type`, is always `"tokens"`. All three go in the `task_budget` object inside `output_config`:

```json
{ "type": "tokens", "total": 64000, "remaining": 40000 }
```

This example describes a 64,000-token budget with 40,000 tokens carried forward.